Imagine a Claude Enterprise organization where one employee uploads a custom Agent Skill in Claude Cowork and a developer uploads another through the Claude Console. Only the first upload can be scanned. The feature involved is Skill content scanning, which Claude Enterprise organizations can turn on for custom Skills uploaded in claude.ai and Claude Cowork. The developer's Skill stays outside its coverage, as does any Skill sent through the Skills API.